Each work item claimed from the self-hosted environment's queue goes through the same steps in the anthropics/claude-quickstarts NVIDIA OpenShell demo. Its session token is pulled from `secret` (a missing token means refusal), the session's sandbox is created or restarted, `ant beta:worker run` receives the token through a pipe, and the sandbox is stopped once the worker exits. `on-work.sh` does that work. It is launched by `ant beta:worker poll --on-work on-work.sh`, which needs an answering gateway, a built image, the environment ID in `claude-lock.json` and the key in `.env`. Checking the gateway, building the image and execing the poller is the job of `start.sh`.